**Resending the same architecture document all afternoon**

During design reviews, a threat modeling tool sends a 200,000-token system description to Claude Mythos 5 with each question that an engineer asks. The verified company behind it notices that it pays for the same text dozens of times.

Prompt caching suits this pattern: storing the text is a cache write, and reusing it is a cache read. For Claude Mythos 5 the rates per million tokens (MTok) are:

| Operation | Rate | 200,000 tokens |
|---|---|---|
| Regular input | $10 | $2.00 |
| 5-minute cache write | $12.50 | $2.50 |
| 1-hour cache write | $20 | $4.00 |
| Cache read | $1 | $0.20 |

A write costs more than regular input, so the saving comes from the reads that follow. The read rate is 10% of base input on Claude Mythos 5, and that percentage differs on some other Claude models.